**Q: Does zero data retention for Claude Code mean that Anthropic keeps nothing when we attest on the Security posture page?**

No. An attestation is a person's recorded statement about a recommended security control, made on the Security posture page in claude.ai Organization settings. Anthropic stores each control's latest attestation along with any comment saved with it. A comment is the person's answer to a question that the page can ask, up to 2,000 characters.

Attestations are stored even when the organization uses zero data retention for Claude Code, customer-managed encryption keys, or a HIPAA-ready Enterprise plan. Although the comment is stored, the Compliance API does not expose it: Activity Feed activities never include it, and the Security posture results endpoint returns no comments.